**Just made a custom skill and got back an ID like `skill_abc123`. Where do I plug it in so my Managed Agent has it?**

Put it in the `skills` array of the agent's CreateAgent body in Claude Managed Agents. Each entry has a `type` that says who provides the skill. Yours is `"custom"`, with your ID as `skill_id` and the `version` written as a string. A skill from Anthropic uses `"anthropic"` and a name such as `xlsx`.

```json
"skills": [
  { "type": "custom", "skill_id": "skill_abc123", "version": "1" },
  { "type": "anthropic", "skill_id": "xlsx" }
]
```

The array accepts up to 500 entries. Note the difference in headers: the Skills API, where skills are created, is out of beta and needs no beta header, but creating the agent requires `anthropic-beta: managed-agents-2026-04-01`.